Whenever a helper script changed at his last job, Owen emailed a new zip file to everyone and hoped they replaced the old one. Now he is a systems administrator looking at ways to connect Claude to his colleagues' tools, and his first question is how newer versions will reach people.

With desktop extensions for Claude Desktop, the answer is the extension marketplace. Desktop extensions are installable packages that run Model Context Protocol (MCP) servers, the programs that connect Claude to tools and data, locally on the user's machine. Users install them with one click through Claude Desktop, and updates are distributed directly through the extension marketplace. Owen does not need to build his zip-file routine again, and he has no cloud infrastructure to provision for the extensions either.